`content` on a mid-conversation system message accepts the same two forms that `user` and `assistant` turns accept in the Claude Messages API: a plain string or content blocks. The message itself is an entry with `"role": "system"` in `messages`, available on supported models such as Claude Opus 5.6. Its instruction applies from the spot where it appears onward. The two entries below carry the same instruction.

```json
{ "role": "system", "content": "From now on, write all SQL as parameterized queries." }
```

```json
{
  "role": "system",
  "content": [{ "type": "text", "text": "From now on, write all SQL as parameterized queries." }]
}
```